Not every project defines its Claude Managed Agents (beta) agent as a file synced by the `ant apply` CLI command. The agent's ID can instead live in an environment variable, a config file or a secrets manager, where each run reads it before calling `sessions.create()`. Something has to create the agent once and write the returned ID to that location, and that piece is a guarded setup script.